**We switched on prompt caching for our Claude API agent and users say it's as slow as before. How is that possible?**

Probably most of the wait sits somewhere caching can't touch. Caching reduces the time spent reading the prompt, which is part of time to first token, the delay before a response starts. An agent's task also includes every call in the loop, all the output tokens, and everything outside the model: tool execution, the network, queues, rate-limit retries and your own processing.

A latency change helps only if it reaches the part of the task where the time is spent. If your logs show tool execution dominating, you need a lever that cuts time outside the model. If long outputs dominate, look at fewer output tokens. Also confirm that cache reads are above zero.